**Givebutter app for Claude: example questions**

The Givebutter listing in the Claude marketplace suggests three sample prompts for its app, which connects a nonprofit's Givebutter fundraising account to Claude. They are "How much did we raise in our spring appeal?", "Who are our top recurring donors this year?" and "Summarize new donors from last week." The first concerns the total raised by an appeal, while the other two concern donors.